**Q: Who has to clear the "big enough to measure" bar when hill-climbing a Claude app's eval? Only the subagent's proposals, I assume, since my own edits are deliberate.**

Both do. A round (apply a change, rerun the eval, record the result) goes only to a change the eval can detect, meaning one whose effect exceeds the noise floor, the run-to-run variation in the score. The test is the same whether an analyzer subagent proposed the change after reading train transcripts or you wrote it directly.

There is one exception. A fix that the user asked for by name still gets its round, even when you expect it to land inside the noise floor. In that case, run it and state that expectation in the round's status message.